**Scoring operational risks by likelihood and impact**

A list of risks is easier to act on when every item shows how likely it is, how much impact it would have, and who owns the fix. Claude can produce that kind of output for operational risks: scores for likelihood and impact, followed by mitigations with named owners. The skill that does this is `/risk-assessment`, part of the Operations plugin for Claude.